# Briefing: the AirOps session at Code w/ Claude 2026

**The session.** "How AirOps chases friction to build AI products with Claude" is a talk from Code w/ Claude 2026. A recording is available to watch from the session's page on claude.com.

**Who is speaking.** The account comes from AirOps, and the session description is written in the company's own voice. It presents the content as "opinionated lessons," so the talk is AirOps' view of what it learned while building.

**What was built.** The lessons come from AirOps Next, which the description lists with three names: Quill, Playbooks and Inbox. The professional setting that the description uses is content marketing.

**What it was built on.** AirOps Next sits on top of two foundations, Claude Managed Agents and the Claude Agent SDK. The description names the pair together and does not say which of Quill, Playbooks or Inbox relies on which.

**What AirOps credits them with.** The benefit that AirOps reports is speed of iteration. Its agents had to reach what it calls the enterprise quality bar, and in the company's words, "Claude Managed Agents and the Claude Agent SDK let us iterate fast enough to hit that bar." This is AirOps' own statement about its development work, and the description attaches no figures to it.